**Could somebody show a before-and-after in Python? I learn best from diffs. I'm on Claude Sonnet 4.6 with a 10000-token thinking budget and want the newer style.**

Your current call uses extended thinking, which sets a fixed budget. With the Anthropic Python SDK it looks like this:

```python
client = anthropic.Anthropic()

response = client.messages.create(
    model="claude-sonnet-4-6",
    max_tokens=16000,
    thinking={"type": "enabled", "budget_tokens": 10000},
    messages=[{"role": "user", "content": "Plan a three-city rail trip."}],
)
```

The newer style is adaptive thinking, where effort controls the depth:

```python
response = client.messages.create(
    model="claude-sonnet-4-6",
    max_tokens=16000,
    thinking={"type": "adaptive"},
    output_config={"effort": "high"},
    messages=[{"role": "user", "content": "Plan a three-city rail trip."}],
)
```

The `model`, `max_tokens` and `messages` arguments are identical in both. The `thinking` value changes, `budget_tokens` disappears, and `output_config` is a new argument of its own. Expect the first request afterward to miss the prompt cache, since thinking settings belong to the cached prompt.